**Q: Can my integration put a form or a chart right inside the Claude conversation, or am I stuck with text?**

You can show interactive UI, and the feature is called an MCP App. An MCP App is an interface, such as a form or a chart, that your plugin's MCP connector displays in the conversation. The connector is the piece of a Claude plugin that gives Claude access to your product, and the UI is built on that connector. MCP Apps are optional, like commands and agents, so add one when your users need something interactive in the conversation. A Claude plugin without one is still complete.